Five default options are available for closing an employment law answer: drafting the relevant document, escalating, getting more facts, watching and waiting, or doing something else. Claude is not bound to offer them unchanged. It is told to use them as a place to begin and to tailor the choices to the answer that was just given. These five are the default branches of the next-steps decision tree in `wage-hour-qa`, the wage/hour Q&A skill in the employment-legal plugin of Anthropic's claude-for-legal GitHub repository.